One unit test keeps failing in a calendar-management agent. It asserts that the last assistant turn in a conversation opens with a reasoning block, and it began failing when the team changed the Python request to Claude Opus 4.6 from `thinking={"type": "enabled", "budget_tokens": 10000}` to `thinking={"type": "adaptive"}`.

The test encodes a rule that belongs to the old mode. With extended thinking, the `"enabled"` setting that uses a fixed budget, the final assistant turn must start with a thinking block. With adaptive thinking on the Claude API, the final assistant turn can start with any block, so a turn that opens with text is valid.

The team can remove the assertion for adaptive requests and read responses by block type. If the same codebase also calls Claude Haiku 4.5 or Claude Opus 4.5 with thinking, the rule still holds there, because those models have only extended thinking.